In the Claude API, an External Key (a customer-managed encryption key configuration) and the Workspace that uses it have to agree on their user profile. Two arrangements are valid: both carry the identical user profile, or neither carries one. A Create Workspace request to `POST /v1/organizations/workspaces` that would leave them different, including a profile on only one side, gets HTTP 400 with the error code `key_profile_mismatch`.